**Q: My Message Batch has `ended_at: null`. Is that a bug? And once it's filled in, I can take it that every request went through fine, right?**

It isn't a bug, and a filled-in value doesn't mean that everything succeeded. In the Message Batches API, `ended_at` is an RFC 3339 datetime that is specified only once processing ends, so it stays null until then. Processing ends when each request in the batch has reached one of four outcomes: succeeded, errored, canceled or expired. A batch with an `ended_at` timestamp can therefore include requests that failed or never completed. To see how the outcomes split, look at the batch's `request_counts` field, which tallies requests by status.